**Worked example: Desktop SSH sessions on a remote build machine**

Priya uses Claude Code Desktop and keeps a large monorepo on a remote machine. She wants to reach it over SSH and keep its git worktrees, the separate checkouts Claude Code creates, small.

1. **Add the connection.** `sshConfigs` puts SSH connections in the Desktop environment selector. For a machine whose host has to be looked up by a command, `sshHostCommands` is the matching key. Both go in user or managed settings, so Priya edits her user file, `~/.claude/settings.json`.

2. **Confirm the host is permitted.** Her organization may use `sshHostAllowlist` to limit the hosts Desktop SSH sessions can reach. That key is managed-only, so adding a host to it is a request to her administrator.

3. **Choose the remote worktree location.** `worktree.location` decides where Desktop SSH sessions create worktrees on the remote machine. Its only scope is the user file; project, local and managed settings are all excluded.

4. **Trim each worktree.** `worktree.sparsePaths` checks out just the directories she needs. `worktree.symlinkDirectories` symlinks large directories into each worktree so they aren't duplicated.

5. **Pick the starting point.** `worktree.baseRef` branches new worktrees from either the remote default branch or the local HEAD.

6. **Consider background sessions.** If she wants them to edit the working copy with no worktree, `worktree.bgIsolation` allows it.

The keys in steps 4 to 6 accept any settings file: user, project (`.claude/settings.json`), local (`.claude/settings.local.json`) or managed. Only `worktree.location` among the worktree keys is confined to the user file.